# Matching exercise: five requests, five permission answers

Each request below comes from a developer using Claude Managed Agents (beta). Decide what to configure, then read the answer. The available permission policies are `auto` (the server allows, denies or asks), `always_ask` (each call waits for approval) and `always_allow` (no check).

**1. "My agent has a dozen ordinary tools and I want a sensible policy."**
Answer: `auto`, the policy to use for most tools. The server determines the handling of each call, and those checks aren't billed on Anthropic-hosted Claude Managed Agents.

**2. "Our on-call engineer has to approve every deploy call."**
Answer: `always_ask`. The `auto` policy fails this requirement because it can run a call that nobody approved.

**3. "I found a third-party MCP server yesterday and the approval prompts slow me down."**
Answer: not `always_allow`, which is reserved for an MCP server that you trust. It skips every check, and a policy in the `mcp_toolset` entry's `default_config.permission_policy` also applies to tools that the server adds later.

**4. "This agent should never have access to one of its tools."**
Answer: disable that tool. No permission policy removes it, because a policy governs only when an enabled tool runs.

**5. "My custom `create_ticket` tool runs inside my own backend. Do policies apply?"**
Answer: yes, policies cover custom tools along with the agent toolset and MCP toolsets. Your application performs the execution, so it should check the outcome of each call before running the tool.